**Exercise with solution: dividing request capacity among three Claude Platform workspaces**

*Setup.* A workspace is a subdivision of an organization on Claude Platform. Each one can carry two kinds of custom limit, which protect against overuse and keep resource distribution fair. A spend limit caps monthly spending. A rate limit restricts requests per minute, input tokens per minute or output tokens per minute.

Assume, for arithmetic only, that an organization is allowed 1,000 requests per minute for one model. Its workspaces are configured like this:

- Batch Jobs: 700 requests per minute
- Chat: 1,200 requests per minute, written through the Rate Limits API
- Sandbox: nothing set

*Questions.* What ceiling does each workspace have, and how much can they send together?

*Solution.*

1. Batch Jobs is held to 700, because a workspace limit can keep a workspace under the organization's limit.
2. Chat is held to 1,000. The Rate Limits API stores the 1,200, but the lower of the workspace and organization values is enforced. No workspace setting raises an organization's limit.
3. Sandbox has a ceiling of 1,000, since unset workspace limits match the organization's.
4. Together they can send 1,000 requests per minute. Organization-wide limits always apply, even when the workspace figures sum to more.

*Follow-up.* To give Sandbox a smaller ceiling, open Rate limits in the Claude Console (`platform.claude.com/spending/rate-limits`), pick Sandbox in the **Workspace** dropdown and click **Edit** next to the model. The Rate Limits API can make the same change in code, and it also reads the current organization and workspace rate limits.